**Tracing limits usage and early-session issues in Claude Code**

Problems that occur early in a long Claude Code session became easier to triage with release 2.1.149, because reports sent through `/feedback` started carrying the conversation from before context compaction. That release also answered the question of what is consuming a user's limits. Skills, subagents, plugins and the cost of each MCP server appear as categories in the breakdown shown by `/usage`.